Some models require data retention, and Anthropic calls them Covered Models. An organization that already holds Legacy zero data retention (Legacy ZDR) can seek a data retention exemption for them, and a company on Claude Platform can seek Enterprise Data Controls. Both requests fall under one submission, the application for the beta Enterprise Frontier Safeguards (EFS) program.